**What's `streamingTransporter` for? Found it in a coworker's Claude setup code.**

It is a request option of the Anthropic PHP SDK that takes a streaming-capable PSR-18 HTTP client. People add it when stream events show up all at once at the end of a response, which happens when the client in use buffers the body. The other fix is to install Guzzle and let the SDK discover and configure it automatically.

```php
use Anthropic\RequestOptions;
use GuzzleHttp\Client as GuzzleClient;

$client = new Client(
    requestOptions: RequestOptions::with(
        streamingTransporter: new GuzzleClient(['stream' => true]),
    ),
);
```

Here `GuzzleHttp\Client` is imported as `GuzzleClient` and created with `'stream' => true`. Another PSR-18 client can take its place, provided that it returns the response body incrementally.